A site manager at a small building firm has a long construction contract on her desk and worries about overlooking a date buried in it. She would like the dates listed, along with a way to check each one.

According to its Claude marketplace listing, Revalidata Contracts lists each deadline and critical date it finds in a contract. An entry gives the date, what happens if it is missed, and the passage it was read from where one was captured. That condition means some entries may come without a supporting passage.

The listing also carries a warning: "It can miss dates". How often this happens is measured and published at https://revalidata.com/accuracy, the listing says. The manager can consult that page to judge how far to rely on the results, knowing the list covers the dates Revalidata found and may not be complete.